**Q: We reach Claude through a cloud provider. Last I heard, schema-constrained JSON was a beta thing on Anthropic's own API only. Still true?**

That's not the current state. Structured outputs with a raw JSON schema, which make Claude's response follow a plain JSON schema you send with the request, are stable on all of these platforms:

- Claude API
- Amazon Bedrock
- Amazon Bedrock (bedrock-runtime)
- Claude Platform on AWS
- Claude Models on Google Cloud (Anthropic managed)
- Claude Models on Google Cloud (Google managed)
- Microsoft Foundry

On AWS, that covers Bedrock, its bedrock-runtime variant and Claude Platform on AWS. On Google Cloud, the feature is stable whether Anthropic or Google manages the offering.